The Eulerian Marketing Platform MCP, which links Claude to a Eulerian Technologies account, lets users put natural-language questions to Eulerian's official documentation. According to its Claude marketplace listing, the answers give guidance on report queries and on how to use the platform. Two entries in its tool list are:

```
ask_documentation_account
how_to_query_flat_aggregate_batch_reporting
```